Each time virologist Ingrid asks an AI for ideas on her stalled assay, she gets advice that could apply to any lab, and whatever background she typed yesterday has to be typed again today. The Claude Academy course AI Fluency for Scientists (beta) addresses this in the part titled "Give AI the context and goals it needs." Its premise is that AIs tend to give generic answers unless they have context about your work. The lessons show what an AI needs to know to be helpful and how to make that context persist between sessions. By the end of that part, Ingrid would have an AI that already knows her research, her methods and her goals, plus five experiments to try with it.